**Summaries, signatures, streams and return trips: what do they describe?**

Four topics come up when an application handles Claude's thinking output on the Claude API. There are summaries and there are signatures. There is the behavior of the content while a response streams, and there is the procedure for returning it to the API. All four describe the blocks that carry thinking in a response. Those blocks come in two forms on Claude Platform: the ordinary thinking block and the redacted thinking block.